**Q: My team builds on Claude Platform and manages everything in the Claude Console. I figured any organization with API access could use the Plugins API to delete Plugins. True?**

That isn't the case. The Claude Plugins API, which includes the Delete Plugin endpoint (`DELETE /v1/organizations/plugins/{plugin_id}`), is offered only to Claude Enterprise organizations. A Claude Platform (Claude Console) organization like yours cannot use it.

There is a second exclusion to know about: organizations with HIPAA readiness enabled don't have the Plugins API either. So the endpoint is usable when the organization is a Claude Enterprise organization and HIPAA readiness is not enabled. In that case, requests authenticate with an Admin API key that has the `write:plugins` scope.